**Eight tool requests without eight model turns**

When the same lookup is needed for many records, Claude can ask for all of them in one reply even with traditional tool calling on the Claude API. A run with claude-sonnet-4-6, shown in the Claude Cookbook tutorial on Programmatic Tool Calling from November 24, 2025, needed expenses for eight engineers. The model's reply opened with a sentence of text and continued with eight requests for the `get_expenses` tool, nine content blocks altogether. An application that read only the first request would have missed seven. Each of those requests is a separate `tool_use` block in the response's content list.